# Decision guide: reading an MCP SDK's tier before adopting it

When SEP-1730 was created on 2025-10-29, people picking a Model Context Protocol (MCP) SDK had three open questions. They lacked a standard way to check support for features like OAuth, sampling or transports, they could not tell how committed maintainers were to fixes and updates, and they had no view of when new protocol versions would be supported. The proposal's tiers help answer these. The criteria below are the design as accepted; the current MCP specification and its changelog govern later changes.

**Choose Tier 1 if you need new protocol features at release.** A Tier 1 SDK passes every conformance test and implements new features before the new spec version comes out. The window between the Release Candidate and that release is two weeks.

**Choose Tier 1 if you need fixed response times.** Its maintainers acknowledge and triage issues within two business days, and they resolve security and critical bugs within seven days. They also document the stable release and SDK versioning clearly.

**Tier 2 fits if you can wait for features.** Such an SDK passes 80% of conformance tests and has six months to implement new protocol features. It has active issue tracking and management and at least one stable release. Because the requirement is 80%, check that the features you depend on are among the supported ones.

**Tier 3 (Experimental) fits if its specialty matches your need and you can do without guarantees.** It may target a specific use case or experimental features. It promises no feature completeness and no update timeline, it may have no stable release, and a niche implementation may stay in this tier.